**Is there one compliance event for parent org settings changes, or a separate event per setting?**

One activity type covers them. In the Compliance API feed (`GET /v1/compliance/activities`), `parent_organization_settings_updated`, whose object is named `ParentOrganizationSettingsUpdated`, records that a parent organization's settings were updated. Its `parent_organization_id` identifies which parent organization was changed, and its `updates` array lists the individual setting changes applied in that update.

Each array entry is one of four kinds:

- `Name`: the parent organization's name
- `ClaudeForIntuneBrowserSSOEnabled`: browser single sign-on for Claude for Intune
- `MicrosoftLoginDomains`: verified email domains with Microsoft sign-in enabled
- `ComplianceKeysDisabled`: the block on creating API keys with compliance access

To see which setting moved, iterate over `updates` and check each entry's `type`.